Shadcn UI, the Claude marketplace plugin that acts as a Model Context Protocol (MCP) server for shadcn/ui components, is made by Janardhan Pollle. Its developer tier is shown as "Verified". The marketplace explains the label this way: "Verified plugins come from developers whose identity Anthropic has verified." The statement concerns the identity of the developer behind the plugin.